Claude Opus 4.7 and later Opus models return a 400 for any Claude API request that carries one of the sampling parameters `temperature`, `top_p` or `top_k`. The value makes no difference: setting the parameter to its default still produces the error. With the `anthropic` Python SDK 1.x, these parameters should be deleted from calls to such models, because moving them into `extra_body` would still place them in the request JSON.